Deciding whether a safety classifier refused a turn in Claude Managed Agents takes an "or" test over two values. Once the session goes idle, read the `session.status_idle` event and compare both `stop_reason.type` and `stop_details.type` with `"refusal"`. One match is enough to count the turn as refused. Because `stop_details` can be `null`, the check has to allow for that before reading its `type`. This applies to the Managed Agents beta of streaming refusals on the Claude API and Claude Platform on AWS.